**Q: What's in the teacher version of the check?**

The teacher file from the k12-check-for-understanding skill, part of Anthropic's anthropics/k12-teacher-skills repository, is named `cfu_[topic-slug]_teacher.html`, with the slug being a short hyphenated topic name such as `equivalent-fractions`. It carries six kinds of content:

- a meta block of label and value rows
- focus and progression callouts
- each item repeated in full
- the correct answer
- the interpretation guide
- a what-to-look-for summary

Because every item appears in full, the teacher sees the same prompts and choices the students see. The companion student file has only prompts, choices or response space, and a name/date line.